**Grouping spans by conversation**

Hiro maintains a viewer that groups AI traffic into conversations. For Claude Code he has been stitching spans together by hand, and his team may change the setting for session IDs on metrics, so he wants a key that doesn't depend on it.

On Claude Code v2.1.300 or later, spans from tracing (beta) include `gen_ai.conversation.id`, an OpenTelemetry GenAI semantic convention attribute. On the main session's spans it holds the session ID. On a subagent's spans it holds the subagent's `agent_id`. Claude Code sets it regardless of the `OTEL_METRICS_INCLUDE_SESSION_ID` setting.

Hiro's grouping code has to allow for two exceptions. Most spans from an in-process teammate omit the attribute. Some spans from a subagent or an in-process teammate include the session ID, so a span with the session ID isn't always from the main session.